A product manager, Lena, inherited a folder of interview transcripts when her team's researcher went on leave. She has never written a findings doc and isn't sure what to ask for beyond "summarize these".

Claude Cowork can do the synthesis, and there is a recommended prompt to copy. Lena first gives Claude access to the transcript folder in the Claude desktop app, then sends this:

```
Synthesize the interview transcripts into a research findings doc. Cluster the observations into 5-7 themes, name each plainly, support each with 2-3 verbatim quotes attributed to participant ID, and end with the open questions the team still needs to answer.
```

The prompt fixes the number of themes, the evidence under each one and the ending of the doc. It works without the Design plugin. Claude reads the transcripts from the folder and writes the findings doc back there.